After chat and Claude Cowork merged on her account, Chloe, a documentary editor, can't remember where Cowork had been saving her shot lists. She also wants to see which folders on her computer she had opened up to it, and she worries that other familiar controls have moved.

In Claude Desktop under the unified Claude experience, the folder that Cowork saved its work to is still there. Chloe finds it by looking for **Storage folder** in **Settings**. The folders she gave Cowork access to are listed under **Trusted folders**.

Two things she uses daily haven't moved: the model picker and the Code tab are in the same places as before. When she asks Claude to work with those local files again, Claude Desktop has to be open, since Claude reaches local files only while the app is open.